**Two server headers that a Zoom Video SDK web app may be missing**

Two response headers have to come from the server that hosts a Zoom Video SDK web app: `Cross-Origin-Opener-Policy` (COOP) set to `same-origin`, and `Cross-Origin-Embedder-Policy` (COEP) set to `require-corp`.

```
Cross-Origin-Opener-Policy: same-origin
Cross-Origin-Embedder-Policy: require-corp
```

The Zoom plugin's Video SDK web troubleshooting guide gives these when dealing with HD video that stays at 360p. Their purpose is to enable SharedArrayBuffer, and the expression `typeof SharedArrayBuffer === 'function'` shows in the browser whether it is available.